Forty thousand podcast transcripts sit in an archive, and the developer of a listening app wants Claude to tag each one by topic. Every request reuses the same long tagging guide through prompt caching, and the bill is still larger than the budget. Nobody needs the tags this afternoon.

The Batch API on Claude Platform fits this job. It takes 50% off every token of a request, and that includes cached tokens, so the repeated tagging guide is discounted along with each transcript and each answer. The price of the discount is timing: results arrive at any time within 24 hours.

The developer keeps caching on, submits the transcripts through the Batch API instead of the interactive path, and schedules the step that publishes the tags so that it tolerates a full 24-hour wait.